Auditing one firing of a Claude Managed Agents deployment (beta) raises several questions, and one record answers them. What triggered it appears in `trigger_context`, for example `{"type": "schedule", "scheduled_at": "2026-05-09T00:00:00Z"}`. The agent involved is in `agent`, with its `type`, `id` and `version`. The outcome shows in `session_id` and `error`, the parent deployment in `deployment_id`, and the record's creation time in `created_at`. That record has its own `id` and is marked `type: "deployment_run"`.